**Which request parameters have to stay identical across a Claude message thread?**

The beta message threads feature of the Claude API calls these fixed fields. Each must be sent on every request of the thread, with the value it had on the create request that started the thread:

- `model`
- `tool_choice`
- `thinking`
- `mcp_servers`, except each server's authorization token
- `context_management`
- `output_config`
- the `skills` inside `container`
- the top-level `cache_control`
- the set of betas in the `anthropic-beta` header

Don't confuse them with `system` and `tools`, which you send once at creation and then omit. Fixed fields work the other way: you repeat them on each continue request, unchanged. The beta set is easy to overlook, since it lives in a header instead of the body.